The upgrade from Claude Sonnet 5 to Claude Sonnet 5.5 cut cost per solved task by 87% on Anthropic's SWE-bench Pro subset, a coding test where an agent works alone and tests check the result, and it scored about 10 points higher at default effort. For most work, the saving is up to 30%. The Opus line shows the same gap: moving from Claude Opus 5 to Claude Opus 5.5 saved 78% per solved task on that subset and 40% on typical workloads. The type of work determines how large an upgrade's saving is.